**My manager asked for a shortlist of models we could move our older Claude integration onto. What are the exact names and version numbers?**

Anthropic documents five of the latest Claude models as migration targets from previous Claude versions:

- Claude Fable 5.2
- Claude Mythos 5.2
- Claude Opus 5.6
- Claude Sonnet 5.6
- Claude Haiku 5.5

Copy the numbers carefully, because they differ across the lineup: Fable and Mythos are at 5.2, Opus and Sonnet at 5.6, and Haiku at 5.5. To narrow the shortlist, use the performance comparisons in the Models overview of the Claude Platform documentation, then read the migration guide that covers the model you pick.